Nested data inside an already built request union can be edited in place in the Anthropic Go SDK. Chain the union's methods down to the property, confirm that the returned pointer is not `nil` (a pointer to the value comes back only if it is present), then assign through it. With `animal` as a value of the illustrative `AnimalUnionParam` type, the methods are `GetOwner()` and `GetAddress()`:

```go
address := animal.GetOwner().GetAddress()
if address != nil {
	address.ZipCode = 94304
}
```